# An mcpdod crash

`mcpdod`, the background daemon of the MCP Inspector's mcpdo tool (v2), takes every connection it held with it when it crashes. Its stdio servers lose their stdin, which normally ends them. Stored OAuth tokens and secrets are unaffected. The next `mcpdo` command starts a fresh daemon, which clears the stale socket, reclaims the lock and writes a new token. The connections do not return on their own, so re-establish each one with `mcpdo connect`.